A team's existing way of calculating a figure may be recorded in its dashboards, in its models or in its SQL files. Finding that established rule is part of how the Claude marketplace plugin Analytics Agent approaches a question about data. Those three places are where it looks, and earlier queries are added to the search on the condition that the user consents.